Priya is a backend developer on her company's Team plan, with the User role in the claude.ai organization. She wants Claude to call a weather API during her Claude Code cloud sessions, and she tries to cover every subdomain at once by typing `*.example.com`. The form refuses it.

Her role explains the refusal. On Team and Enterprise plans, people with the Admin or User role who add a network secret to their own cloud environment get a shorter **Add secret** form. A network secret is an API key stored outside the session's VM, which Anthropic's agent proxy attaches to matching requests. The shorter form takes one secret for one host, and its **Host** field accepts a single name such as `api.example.com`, with no `*.` wildcard. Priya enters the exact host that her code calls and saves the secret.